A marketing director is impatient. She wants a freelance writer starting Monday and asks the company's general counsel why anyone needs to review the setup first, when it can be sorted out later if a problem appears.

The general counsel can borrow the reasoning stated in the worker-classification skill, part of the employment-legal plugin in Anthropic's claude-for-legal GitHub repository: "The most expensive classification decision is the one nobody made consciously." The skill describes how it happens. Someone describes what they want ("a contractor"), the engagement starts, and two years later the facts look like employment.

For that reason the skill walks the applicable classification tests on the proposed arrangement before it starts, and tells the user when what they describe does not match the structure they are trying to use. The general counsel runs `/employment-legal:worker-classification` on the writer's planned terms before Monday.